Credential matching in the Claude Tag API (beta, Claude Enterprise organizations only) checks several things for a credential you add. Claude's request must be HTTPS on port 443, with any method, and must fit both a host and a path prefix. `api.example.com` matches that single host; `*.example.com` matches everything under `example.com` at any depth while excluding `example.com`. Requests that domain entries don't cover never get a credential, although the API accepts their hosts. In an Anthropic-hosted environment, that includes GitHub requests and those from Claude's fetch tool.